To confirm that a repository is still at the commit that was scanned, Claude runs `GIT_TERMINAL_PROMPT=0 git rev-parse HEAD` before resuming a stopped Claude Security scan. The check applies only if the run's `scan-meta.json` contains a `revision.commit`. It is made from the scan call's `scanRoot` folder, so that git uses the settings that the commit-recording script used. If the working folder shown by `pwd` is elsewhere, `-C '<the call's scanRoot>'` is added, and an approval prompt from Claude Code may follow as an expected step. The procedure is in the plugin's `continue-scan.md` recipe.